A publishing house has a deploy script that uploads its editorial add-on for Claude and then fetches it again to confirm what was stored. The upload step works, but the confirmation step isn't permitted with the same key, and the developer is thinking of juggling two keys.

The cause is how scopes work in the Plugins API for Claude Enterprise organizations. The key holds only `write:plugins`, which covers `POST` and `DELETE` endpoints and grants no reads. Uploading with `POST /v1/organizations/plugins` is allowed, while looking the plugin up with `GET /v1/organizations/plugins/{plugin_id}` needs a read scope.

A second key is unnecessary, since one Enterprise Admin API key can carry several scopes. An integration that uploads a plugin and reads it back needs both `read:plugins` and `write:plugins`, so the primary owner creates a key with the two scopes on the API settings page in claude.ai.